A film festival has wrapped, and its scheduling tool no longer runs agent sessions for this year's coordinator. The developer wants to retire the container that was created to hold the coordinator's Slack login.

That container is a vault in Claude Managed Agents: it holds credentials for MCP servers, and sessions attach it through `vault_ids`. Archiving it is one call in the Ruby SDK, under the `client.beta` namespace:

```ruby
require "anthropic"

client = Anthropic::Client.new
client.beta.vaults.archive(vault.id)
```

The vault's ID is the positional argument of `client.beta.vaults.archive`, written without a keyword. It is the ID returned when the vault was made with `client.beta.vaults.create`, a value like `"vlt_01ABC..."`, so the scheduling tool keeps that ID next to the coordinator's record and passes it in when the festival ends.